**Q: If I state a rule in CLAUDE.md and repeat it in my output style, that makes it guaranteed in Claude Code, right?**

No. You can use the two together: CLAUDE.md carries what Claude should know about the project, and an output style sets how Claude responds. But Claude follows both as instructions, so neither one is enforced, and writing the rule in both places doesn't change that.

Anything that has to happen every time should be a hook. A hook is a script, HTTP request, MCP tool call, prompt, or subagent that Claude Code runs when it reaches a lifecycle event, and it fires on that event without Claude deciding. Running ESLint after every file edit is a typical example.